**Bun development commands for the Claude Code base action**

The Claude Code base action, kept in the `base-action` directory of anthropics/claude-code-action, lists five development commands in its CLAUDE.md, all run through the Bun runtime:

```bash
bun install           # install dependencies
bun run typecheck     # build/type check
bun run format        # format code
bun run format:check  # check formatting
bun test              # run tests
```

Two of the commands concern formatting: `bun run format` formats the code, while `bun run format:check` checks the formatting. The build and type check step is a single command, `bun run typecheck`.